A Skill that reaches for paths outside its directory, or that tells Claude to use tools such as bash, raises Medium concern in an enterprise review. Findings rated High are bundled scripts that execute code, directives that manipulate Claude's behavior, references to MCP servers, patterns of network access, and credentials written into the files. This split of five High indicators and two Medium ones is the risk tier assessment used to vet Agent Skills before approval.